A weather data provider changes its API: the key that used to travel in a request header now belongs in the JSON payload. Noor, who builds crop-planning agents, needs the stored secret filled in at the new spot.

The setting for this is `injection_location` on an environment variable credential, and she changes it through Update a Credential in the Claude API (beta), `POST /v1/vaults/{vault_id}/credentials/{credential_id}`. The object has two optional booleans that say where the secret stored in the vault is substituted for its placeholder. `body` substitutes it when the placeholder appears in the request body. `header` substitutes it when the placeholder appears in a request header value.

```json
{
  "auth": {
    "type": "environment_variable",
    "injection_location": {"body": true, "header": false}
  }
}
```

With this body, Noor turns on substitution in request bodies and turns it off for header values.